Variables for a Zoom REST API integration fall into two groups in the environment variables reference of the Zoom plugin for Claude, published in Anthropic's knowledge-work-plugins repository. One group is the five standard `.env` keys, each with a location in Zoom Marketplace where its value is found. The other group holds two values described as runtime-only, and these are not part of the standard set:

```
ZOOM_ACCESS_TOKEN
ZOOM_REFRESH_TOKEN
```